**Briefing: the ground rules of the `openshell-sandbox` skill**

The `openshell-sandbox` skill is the walkthrough that Claude follows when someone asks to set up, run, adapt, or debug the NVIDIA OpenShell quickstart for Claude Managed Agents. It lives in the anthropics/claude-quickstarts repository as `managed-agents/self-hosted-sandboxes/openshell/setup-skill.md`, and it runs from the host check and the OpenShell install through creating the agent and environment, a first session, confirmation that the policy held, and edits to `policy.yaml` for the user's own agent. Before the steps begin, it gives Claude several rules.

**Secrets.** Claude must never print the environment key or a session token. The user is asked to paste the key into `.env` themselves.

**Installation.** Claude asks before installing anything. The reason given is that the OpenShell installer adds a system package and starts a service.

**Policy.** An error is not grounds for loosening `policy.yaml`, the file that lists what the sandbox may do. The first session, in step 6, runs five test commands, and three of them are supposed to fail. The settings `enforcement: enforce` and `compatibility: hard_requirement` stay as they are, since the default for each lets violations through.

**Shells.** Steps 6 to 8 share three variables: `$session`, `$environment`, and `$sandbox`. A person simply keeps one terminal open. In Claude Code every command runs in a new shell, so each command that uses the variables has to begin by setting them again, and `./start.sh` should run in the background with its output going to a file that Claude can read.

**Fields.** Policy fields are to be looked up in the skill's policy reference, not guessed.